**Why claude.ai/design stays open only until December 14**

Maintaining two versions of a product slows fixes for each, and Anthropic gave that reason on October 8, 2026 for merging a standalone site into Claude. The site, claude.ai/design, remains available until December 14 so that people can move. The second version has existed since September 16 within every Claude conversation and draws on a user's files, connectors, and context. Both are versions of Claude Design, which began as the standalone site.